**Locking the corporate launcher on in Claude Desktop on 3P**

An administrator who wants to stop users from switching off the launcher that starts Claude Code for Code sessions in Claude Desktop on 3P has to set `claudeCodeProcessWrapperEnabled` somewhere users have no ability to edit. It should sit next to the organization's other app-behavior keys, in one profile with them. If that profile carries keys outside the app-behavior group, the device must additionally be kept on it. The place that meets the requirement is the device's managed profile.